Extended thinking is the manual thinking mode of earlier Claude models, controlled through `budget_tokens`. On Claude Opus 4.6 it is deprecated. The mode that Claude Opus 4.6 offers without that warning is adaptive thinking, where the model itself chooses how much to think and the effort parameter steers the choice. The two modes differ in who sets the amount of thinking: the developer in extended thinking, the model in adaptive thinking.